# How `claude plugin validate` identifies a manifest file and reports a verdict

Claude Code's `claude plugin validate` command runs from the shell, outside a session, and accepts a directory or a single manifest file. A manifest file can be one of two kinds. A plugin manifest (`plugin.json`) describes one plugin, and a marketplace manifest (`marketplace.json`) lists plugins that people can install.

## Deciding the kind

The file's name and location come first. Naming a file `plugin.json` or `marketplace.json` selects the checks that it receives. Any other file inside a `.claude-plugin` directory is validated as a plugin manifest.

A file with some other name, outside a `.claude-plugin` directory, is classified by its fields. Claude Code treats it as a marketplace in three cases:

1. `plugins` is an array.
2. Both `plugins` and `owner` are present.
3. It has a field that only `marketplace.json` defines, such as `owner`, and no field that only `plugin.json` defines, such as `author`.

A file that matches none of the three is validated as a plugin manifest.

## Reading the result

The output shows the file that was validated, any errors and warnings with their paths, and a verdict line. The exit code follows the verdict.

`Validation passed` and `Validation passed with warnings` both exit `0` and mean that the manifest loads. An error produces `Validation failed` and exit `1`.

The `--strict` flag treats warnings as errors:

```bash
claude plugin validate ./my-plugin --strict
```

With this flag, exit `0` also means that the run had no warnings. A warning produces exit `1` and the line `Validation failed (--strict treats warnings as errors)`.